Which models can start a job without their reasoning being lost at handoff? The developer of a garden-design planner asks this because cheap early questions go to one Claude model and the final planting layout goes to Claude Opus 5.6 in the same conversation.

On the Messages API, reasoning is held in thinking blocks, and whether it carries over depends on the model that wrote them. When a conversation switches to Claude Opus 5.6, reasoning carries over from Claude Opus 5.5, Claude Sonnet 5.6, Claude Haiku 5.5, and earlier models in those classes. The Claude Fable and Claude Mythos lines are narrower: only Claude Fable 5.2 and Claude Mythos 5.2 qualify.

The planner can open on Claude Haiku 5.5, for instance, and send the full history at handoff. If it opened on another Fable or Mythos version, the API would drop those unreadable blocks without billing for them.